**What are the per-second rate limits for the Zoom REST API on each plan?**

The `build-zoom-rest-api-app` skill in the Zoom plugin (partner-built/zoom-plugin in Anthropic's knowledge-work-plugins repository) describes Zoom REST API rate limits as per-account and shared across all apps. It gives the figures by plan for three request categories, Light, Medium and Heavy:

| Plan | Light | Medium | Heavy |
|---|---|---|---|
| Free | 4/sec | 2/sec | 1/sec |
| Pro | 30/sec | 20/sec | 10/sec |
| Business+ | 80/sec | 60/sec | 40/sec |

Because the limits belong to the account, two apps on one Pro account draw on the same 30 Light requests per second instead of getting 30 each.